For a quarterly tidy-up, an operations analyst at a publishing house is asked two things about a certain access group: how old it is, and when it last changed. She also needs to know the format of the dates so that her report can parse them.

Both answers come from the `anthropic_rbac_group` data source in the Anthropic Terraform provider (`anthropics/anthropic`, public beta), which reads an RBAC (role-based access control) Group when given its ID in `rbac_group_id`. The read-only attribute `created_at` holds the time when the RBAC Group was created, and `updated_at` holds the time when it was last updated. Each has the type String and contains an RFC 3339 timestamp, a standard text format for a date and time.

The analyst takes the group's age from `created_at` and its latest change from `updated_at`, and she sets her report to parse both strings as RFC 3339.